**Runbook: withdrawing a misbehaving plugin from Claude in Slack**

Use this runbook when a plugin's hook or MCP server is causing problems. Those components run in every session that uses a Claude Tag Bundle holding the plugin; a Bundle is what gives Claude tools in the Slack channels and workspaces it's attached to. The API steps use the Claude Tag API, in beta for Claude Enterprise organizations only.

**Don't rely on installation settings.** Making the plugin `not_available`, or limiting it to a group of members, might not stop a Bundle from loading it. The plugin has to be removed everywhere it was added.

**Warn affected teams.** Updating a Bundle's plugins can end a session running in one of its channels and start a replacement.

**Remove it in this order:**

1. Take the plugin's ID out of every list your pipeline sends, so a later run doesn't add it back.
2. List your Bundles, read the plugins of each, and write down which ones hold the plugin.
3. Update each of those Bundles, sending the full list from a fresh read without the plugin's ID. Anything else you omit is removed too.
4. Open claude.ai for any Bundle that the API refuses to change, and remove the plugin there.
5. Stay in claude.ai and check the attachment places that step 2 can miss. They include all of Slack, a Slack workspace, and a Slack channel where an admin or a member added the plugin.

**Expect stragglers.** A session that was already running might keep the plugin even after all five steps.